Switching a Java project from Maven to Gradle changes how its Claude API dependency is written but leaves the three identifying values alone. In Maven they are separate elements:

```xml
<dependency>
    <groupId>com.anthropic</groupId>
    <artifactId>anthropic-java</artifactId>
    <version>3.27.0</version>
</dependency>
```

Gradle joins them with colons into a single string:

```kotlin
implementation("com.anthropic:anthropic-java:3.27.0")
```

Either form installs version 3.27.0 of the Anthropic Java SDK, whose group ID is `com.anthropic` and whose artifact ID is `anthropic-java`.